**Q: Our collector had an outage and has been healthy again for a while, but nothing is arriving from Claude Platform. I figured it would resume by itself once the endpoint recovered.**

It won't resume if the destination was disabled automatically. A telemetry destination is the endpoint registered for your organization to receive telemetry. When one is disabled automatically after deliveries to it failed, no telemetry is sent to it until an administrator enables it again.

The Claude Compliance API feed records this as a `platform_telemetry_destination_auto_disabled` activity:

```http
GET /v1/compliance/activities?activity_types[]=platform_telemetry_destination_auto_disabled
```

The activity's `telemetry_destination_id` field, a tagged ID such as `"tdst_01HX..."`, identifies the affected destination, and `trigger` gives the reason. If you find an entry for your destination, ask an administrator to enable it again.